**Worked example: one developer's Claude Code user settings**

Priya uses Claude Code with Google Cloud's Agent Platform for some work and a claude.ai login for the rest. Her `~/.claude/settings.json` contains two keys:

```json
{
  "gcpAuthRefresh": "gcloud auth application-default login",
  "forceLoginOrgUUID": "xxxxxxxx-xxxx-xxxx-xxxx-xxxxxxxxxxxx"
}
```

*Expired credentials.* Before she added `gcpAuthRefresh`, which is unset by default, Priya refreshed her Google Cloud Application Default Credentials herself. Now Claude Code runs her shell command whenever it finds those credentials expired or can't load them.

*Three windows at once.* She has two terminals and an IDE window open, all using the same command and credentials, and all three find the credentials expired at the same time. Only one process runs `gcloud auth application-default login`, while the other two wait for that run. Should a waiting process reach 60 seconds with a request pending, it runs the command itself. To switch this coordination off, she would set an environment variable:

```bash
export CLAUDE_CODE_DISABLE_AUTH_REFRESH_LOCK=1
```

*Logging in to Anthropic.* Her `forceLoginOrgUUID` value is a single UUID string, so Claude Code pre-selects that organization during a claude.ai or Claude Console login. The key also accepts an array of strings for several organizations. Because a user settings file isn't a managed source, Claude Code doesn't check which organization her login belongs to.

*A missing option.* Priya notices that the keyless Console sign-in is no longer offered. That follows from the key being present: setting `forceLoginOrgUUID` in any settings file removes the offer in the sessions that file applies to.